Entries in a system-wide `known_hosts` file or a `RevokedHostKeys` file can go unread when Claude Desktop on Windows verifies a host key for an SSH remote session, with only the user's own `known_hosts` file counting. That is the behavior of the app's built-in SSH client. Moving hosts to the OpenSSH client puts `ssh`'s own host key check in its place.